**The start delay on local scheduled tasks**

The start delay on a Claude Code Desktop local scheduled task is a small offset of a few minutes added after the scheduled time. Every task gets one, and its purpose is to stagger API traffic. The delay is deterministic, meaning that a given task begins at the same offset on every run.